**Walkthrough: the life of a Cowork task in a third-party deployment**

Consider a user who runs two Cowork tasks in Claude Desktop v18.19841.1 (2026-12-01), on a third-party (3P) deployment that uses a gateway. Three changes in that release affected the tasks.

**At the start of the second task.** The release separated two kinds of instructions in the prompt cache: those that every task shares and those that belong to one task. The second task could therefore reuse the cached shared instructions. This improvement applied to Cowork with gateways, and equally with Bedrock, Vertex AI and Foundry.

**While the task ran.** The administrator's `otlpContentCapture` setting listed `assistantResponses`. From this release, Claude could send the user messages during a task in deployments where that setting listed `assistantResponses`, `userPrompts` or `toolDetails`. What the collector stored depended on the configuration. A collector that captured Claude's responses got each message as a response. Had the setting listed only `toolDetails`, the record would have held just the message's length.

**When the administrator changed a setting.** Partway through, the administrator edited `managed-mcp.json`. After a change of that kind, the next message usually restarted Claude Code and continued, and the task's background work could end. Edits to Desktop's configuration or to Claude Code's managed settings triggered the same restart, in open chats and local Code sessions as well as in tasks. A plugin change did too, although for Code that held only on macOS.